The Claude Security plugin for Claude Code drafts every patch for a scan finding in a scratch copy of your repository, separate from the files that you work in. The scratch copy isn't a guarantee, because an agent can still edit your own files by mistake during the job. Check the working tree once the patch job ends:

```bash
git status
```